A small studio builds a bug-triage helper for its mobile game. The first draft consists of a model choice and a system prompt, and the developer realizes that instructions alone won't give the helper the abilities it needs. He is about to list all the helper functions he would have to write himself.

Before doing that, he should look at the Tools field in the Claude Console agent builder, the beta visual interface for configuring Claude Managed Agents. That field extends an agent's capabilities from two sources. One is a pre-built agent toolset, which comes ready made. The other is MCP tools; the builder has a separate MCP servers field where remote servers are added by URL. He selects tools for the triage agent, then starts a test session in Console to check that the selection produces the behavior he expects.